**`zoom_events_tickets:read` versus `zoom_events_tickets:read:admin`: the admin one exposes more endpoints, right?**

It doesn't. In the classic OAuth scopes reference shipped with the Zoom plugin in anthropics/knowledge-work-plugins, both Zoom Events scopes list an identical pair of APIs: Get a ticket and List tickets. Their descriptions are worded differently. `zoom_events_tickets:read` reads "View event tickets and event ticket details", and `zoom_events_tickets:read:admin` reads "View event tickets information". Neither one includes calls that change tickets. Creating, updating and deleting tickets are listed under the separate write scopes for Zoom Events tickets.